**"Cheapest discriminating test:" in root-cause-capa**

"Cheapest discriminating test:" is a required line in the output of root-cause-capa, a skill in Anthropic's Claude for Manufacturing plugin. It comes after the ranked list of candidate causal chains and appears once for the whole list. The line names the single test, chosen across all candidates, that settles the most for the least effort, and it states which candidates that test separates. The skill says this line "is what turns a ranked list into tomorrow morning's plan."